# Design note: implementing replay in an MCP Events server

Scope: a Model Context Protocol server offering the Events extension as accepted in SEP-3415 (created 2026-10-05, status Final). A cursor is the opaque position string that the server issues and clients send back to resume.

**Decide replay once per event type.** A type that has ever produced a non-null cursor SHOULD always produce one, and a type that returns `null` SHOULD never switch. Clients can then branch at subscribe time and skip the check on each delivery.

**Compute the start position.** In all three modes a request may carry `maxAgeMs`, an integer count of milliseconds. The start is whichever comes later, the supplied `cursor` or `now − maxAgeMs`. With `maxAgeMs: 300000`, a week-old cursor yields five minutes of backlog at most. Disregard the field when `cursor` is `null` or the type lacks replay.

**Choose how to reach it.**

| Upstream | Strategy |
| - | - |
| Time-addressed reads (Gmail `after:`, Slack `oldest=`, Kafka `offsetsForTimes`) | SHOULD seek directly |
| No such reads | MAY replay from `cursor`, discarding events with a `timestamp` older than the floor |
| No such reads, scan prohibitively expensive | MAY reset to now and return `truncated: true` |

**Report skipped events.** Two rules of different strength apply. When the `maxAgeMs` floor overtakes the cursor, the server SHOULD set `truncated: true` on its first response, meaning the poll result, `notifications/events/active` for push, or the webhook subscribe response. When the server imposes a replay ceiling of its own, which it MAY do regardless of `maxAgeMs`, it MUST set `truncated: true`.